**`compaction` on a token counting request**

The `compaction` parameter, which triggers on-demand compaction on the Claude Messages API (beta, header `compact-2026-09-04`), is ignored by the token counting endpoint.

```json
{"compaction": {"type": "summarize"}}
```

One case breaks that rule. When a token counting request sets this parameter and its `messages` include a `tool_result` block from an async tool with `status: "running"`, the endpoint returns a 400 error, the same one a compaction request would get.